If you already know what finished work looks like, the stop condition is the thing you can delegate in Claude Code. The `/goal` command does this: whenever Claude tries to stop, an evaluator model checks your condition and sends it back to work until the goal is met or your turn limit is reached. "Loop engineering: Getting started with loops," published June 30, 2026, calls this arrangement a goal-based loop.